**I don't write code, I just review the decks. Is it true that a real PowerPoint table keeps its columns lined up even when some cells have longer text?**

Yes, that is one of the visual signs given in the PowerPoint XML Reference of the pitch-deck skill, part of the Pitch Agent in anthropics/financial-services. The reference lists three under visual verification in an exported image. Columns align perfectly regardless of content length. Cell borders are consistent. Selecting the table selects all of its cells as a unit.

These signs help separate an actual table object from text arranged with separators, and the reference requires that verification after any table is created.